**Questions and answers: how far one Claude Cowork conversation can take a comparison**

*Do I need separate sessions for my internal documents and for web data?*
No. Claude Cowork reads scattered documents in your local folders and pulls live web data within the same conversation, then merges them into a single output. One example is a chart of quarterly revenue from board decks set beside GDP growth and inflation from FRED, a website of economic data.

*Can it use data that appears only as a chart on a web page?*
Yes, through Claude in Chrome, the connector that links Claude to websites in your browser. Shown a chart there, Claude extracts the numbers behind it, going beyond the labeled points. The technique applies to dashboards, reports and data tools where exporting is not easy.

*My chart has GDP growth and inflation. Can I add more economic context later?*
A follow-up prompt does it. Ask for further FRED indicators, such as the unemployment rate and consumer confidence. Claude fetches them and updates the chart you already have, so that all four indicators appear against your revenue growth.

*What about earlier years?*
If older board decks exist, tell Claude where to find them. A follow-up saying that the 2024 and 2023 decks are in the archive folder, and asking for a 3-year trend, leads Claude to read those decks and extend the 2025 chart into a multi-year comparison of your growth against the economy.

*Which follow-up widens which side of the comparison?*
Extra indicators add series from the web, while prior-year decks add history from your own folders. Both are requested in the conversation that produced the original chart.